During a review of a design-system build agent, an engineer assumes that letting the sandbox download from the npm registry gives it no way to publish there.

That assumption is wrong for Claude Managed Agents (beta). A cloud environment decides network access per host and does not look at the operation. Once a host is allowed, whether through `allowed_hosts` or through `allow_package_managers`, the sandbox can send it any request. Publishing a package and running `git push` are both possible, with whatever credential the command provides.

One exception exists under `limited` networking: Go's module services, `proxy.golang.org` among them, take only some `GET` and `HEAD` requests.

To put a check on uploads, the engineer can change the permission policy of the `bash` tool to `always_ask` or `auto`. The agent toolset's default policy, `always_allow`, runs commands without approval.